A live demo dashboard shows Claude's tool arguments as they stream in. The developer's client attaches the `fine-grained-tool-streaming-2025-05-14` beta header to every request. When she adds desktop control, the Claude API answers with `invalid_request_error`.

Desktop control comes from `computer_toolset_20260801`, a client toolset: one `tools` entry declaring member tools that her application runs. Client toolsets do not support that beta header, and `browser_toolset_20260801` rejects it in the same way. She removes the header from any request that declares either toolset.

Streaming itself still works. For a member call, the whole `input` arrives in one complete `input_json_delta` instead of in fragments. Her dashboard can display the arguments for each desktop action all at once when that delta arrives, and it needs no logic for stitching together partial member input.